**Q: I run Claude Code inside WSL2 on my work laptop, and `/login` says `Claude Code only signs in to <host> from inside its declared network <block>`. I'm in the office, so what gives?**

Your administrator declared a network block for the Claude apps gateway in the `gatewayInternalNetworks` managed setting, and Claude Code signs in only from inside it. A WSL2 or container NAT segment can put you outside the block, as can a VPN address pool or a network that isn't your company's. Run `/login` from the host operating system on the company network.

If the address shown in the message is also your organization's own public space, the administrator can replace the gateway's entry with one block covering both, up to `/8`.